**What an MCP client keeps after a corporate login**

Employees sign in to a Model Context Protocol (MCP) client with their corporate credentials when the client supports single sign-on through the organization's identity provider (IdP). This support is a requirement of the Enterprise-Managed Authorization extension. The login produces either an OpenID ID Token or a SAML assertion, and the client has to save it, because a later step presents it to the IdP to request an authorization grant for MCP server access. The extension's name for this saved item is the Identity Assertion.